**Q: Half our company ignores email, and we're starting unified Claude with one team before the rest. Can the announcement in the Claude Enterprise rollout kit handle that?**

Yes on both counts. The announcement template in the Claude Enterprise end-user rollout kit on Claude Academy comes in an email version and a shorter version for your internal messaging tool. Both explain that chat and Cowork are becoming one experience.

The email handles staging with this line: "[Pilot group or team] starts on [date]. Everyone else follows on [date]." Send the announcement a few days before each group gets access. The kit doesn't cover organizations using zero data retention for Claude Code, the HIPAA-ready configuration, or customer-managed encryption keys, where unified Claude isn't yet available.